**From beginning balance to ending balance**

Beginning balance plus activity less reversals equals ending balance: this relation is the structure of a roll-forward schedule for a balance-sheet account. For month-end close packages, such a schedule can be built with every component tied to the general ledger (GL). In the Claude marketplace's Month End Closer plugin, the skill responsible for it is named `roll-forward`.